Two routes exist for changing how many requests, input tokens or output tokens per minute a Claude Platform workspace may use. By hand, go to `platform.claude.com/spending/rate-limits` in the Claude Console, pick the workspace from the **Workspace** dropdown, then click **Edit** next to the model in question. From a script, call the Rate Limits API. It sets workspace rate limits, and it returns the current limits for both the organization and its workspaces.